**Q: To save time, I was going to make the Subject pattern on our Claude sign-in app really broad. It's our own identity provider, so what's the risk?**

`auth.claude.com` accepts any token from your identity provider that matches what you configured. With a broad pattern, tokens that the provider issues to workloads other than your back end can match and be accepted as proof that a request comes from your app.

The **Subject pattern** is what your back end's tokens must match in their `sub` claim. You can instead set claim conditions under **Advanced match options**. Either way, make the match as narrow as your back end allows. These settings cover signed-JWT authentication for confidential clients in signing in with Claude, which is in beta.